Oldest-first is the default order in which the Claude Compliance API returns a local session's transcript. A caller who wants to read what was said in one particular local session adds `/messages` after that session's ID and makes a GET request. The endpoint, part of the Sessions group, is titled "Retrieve local session messages":

```
GET /v1/compliance/apps/sessions/local/{local_session_id}/messages
```